An operations engineer at a small asset manager is writing an internal guide to the tools that analysts will see in Claude. The analysts have asked what exists for looking things up, filtering companies, checking dates and identifying a security, and she needs the exact names.

Bigdata.com's Claude marketplace listing supplies them. For search, screening and the calendar, it includes `bigdata_search`, `bigdata_screen_companies` and `bigdata_events_calendar`. For entities and securities, it includes `find_entities`, `find_securities` and `get_securities`. One detail matters for her guide: the first three names start with the `bigdata_` prefix, while the three entity and security tools do not, although all six belong to the Bigdata.com listing. A guide that collected only the names beginning with `bigdata_` would leave out `find_entities`, `find_securities` and `get_securities`.